**Bedrock default Sonnet model across Claude Code releases**

The default Sonnet model that Claude Code used on Amazon Bedrock changed in steps. Version 1.0.88 updated it to Sonnet 4. Version 2.0.1 skipped the Sonnet 4.5 default model setting change for both Bedrock and Vertex. Version 2.0.8 then updated the Bedrock default to this model ID:

```
global.anthropic.claude-sonnet-4-5-20250929-v1:0
```